**Comparing a prompt's output with expected criteria**

Once you have test cases in `dataset.json` and a `run_prompt` function that returns the model's response for a test case, the next job is to check those responses against expected criteria. The Python pipeline in Claude Academy's "Claude with Amazon Bedrock" course does this through a `PromptEvaluator` instance, here called `evaluator`, and its `run_evaluation` method:

```python
results = evaluator.run_evaluation(
    run_prompt_function=run_prompt,
    dataset_file="dataset.json",
    extra_criteria="""
    The output should include:
    - Daily caloric total
    - Macronutrient breakdown
    - Meals with exact foods, portions, and timing
    """
)
```